**Q: Main and our release branches are locked down with rulesets. Is that enough to keep Actions secrets away from PR Steward before I enable it for a bot?**

Not by itself. Check whether your installation of the Claude GitHub App grants write on workflows, which lets PR Steward push changes to workflow files. With that permission, a PR Steward session can push a workflow file to a new branch, and GitHub Actions can run it there with your Actions secrets. The branch rules on your default branch and release branches don't apply to that new branch. Review the permission before you list any bot in the repository's `.claude/skills/steward/SKILL.md` file.